**`BetaManagedAgentsAgentMessageEvent::Type::AGENT_MESSAGE` was removed from Ruby SDK v2**

`Anthropic::Beta::Sessions::BetaManagedAgentsAgentMessageEvent::Type::AGENT_MESSAGE` named the type of an agent message event in earlier Claude Ruby SDK versions. Version 2, which uses API version `2026-10-21`, does not define it. Use the symbol:

```ruby
event.type == :"agent.message"
```

The SDK now declares required one-value fields as a constant, the way `Anthropic::TextBlockParam` already declared its `type`. An optional field is left as an enum, and the `type` of `Anthropic::Beta::BetaManagedAgentsGlobToolConfigParams` is one example.